It is Monday morning at a landscaping company, and the office manager, Priya, has a meeting with the owner in ten minutes. He always asks the same three things: what do we owe soon, who did we already pay, and what is stuck waiting for a sign-off?

With the Melio plugin connected to Claude, Priya can put those questions in plain language. Melio is the service the company uses to pay its bills, and the plugin links that account to Claude. She could type "Which bills are coming due?" and then "What have we paid, and to whom?" and finally "Which payments are waiting for approval?" The plugin covers all three views: upcoming bills, past payments along with their recipients, and payments pending approval. Ordinary sentences are enough, provided the Melio account has been connected to Claude first.